# Worked example: changing a tool's schema during a Claude conversation

An analytics assistant runs on `claude-opus-5-6` through the Messages API on the Claude API. Each request sends the beta header `inline-tools-2026-09-15`, which allows `role: "system"` messages to define tools by value, and `tools` holds one non-deferred tool, `get_weather`.

**A database connects.** After a user turn, the app appends a definition:

```json
{
  "role": "system",
  "content": [
    {
      "type": "tool_addition",
      "tool": {
        "type": "tool_definition",
        "definition": {
          "name": "db_query",
          "description": "Run a read-only SQL query against the analytics database.",
          "input_schema": {
            "type": "object",
            "properties": { "sql": { "type": "string" } },
            "required": ["sql"]
          }
        }
      }
    }
  ]
}
```

From here `db_query` is callable like any declared tool, and calls come back as `tool_use` blocks carrying its name and input.

**A retry repeats the definition.** Because the copy matches the original exactly, nothing changes.

**The backend gains a row limit.** The app appends another `tool_addition`, keeping the name and altering the schema:

```json
{
  "type": "tool_definition",
  "definition": {
    "name": "db_query",
    "description": "Run a read-only SQL query against the analytics database.",
    "input_schema": {
      "type": "object",
      "properties": {
        "sql": { "type": "string" },
        "row_limit": { "type": "string" }
      },
      "required": ["sql", "row_limit"]
    }
  }
}
```

The new definition takes over at that position and governs the rest of the conversation. Moving a server tool to a newer version follows the same pattern. Reusing a name across tool types does not: that yields a 400 error with `error.details.error_code` equal to `tool_name_conflict`. A version upgrade of one tool is not a change of type.

**The database goes offline and later returns.** The app withdraws the tool with a `tool_removal` block, which needs a reference rather than the definition. Once the database is back, the removed tool can be re-offered or defined afresh.